**Handling a 403 when denying a spend limit increase request**

If `POST /v1/organizations/spend_limit_increase_requests/{spend_limit_increase_request_id}/deny` answers with HTTP 403, the response body's `error.details.error_code` is the place to look for a specific code. Error handling for this Claude API call, Deny Spend Limit Increase Request, should cover the general HTTP errors that any method can produce. Beyond those, the specific code listed for the endpoint, paired with status 403, is `sandbox_egress_restricted`.